**My loop over the Compliance API local session list checks `has_more` and never finds it. How is paging supposed to work?**

That field does not exist on `GET /v1/compliance/apps/sessions/local`, the list of Claude Enterprise sessions on users' machines. Read `next_page` from each response, send its value as the `page` query parameter on the following request, and stop once `next_page` is `null`. Paging moves forward only.

Each response holds at most `limit` results, with a default of 100 and a maximum of 500. Sessions arrive newest first by `created_at`, and sessions with the same timestamp follow a fixed server-side order.